Marcus maintains a set of test tasks in which Claude writes short Python helper functions for a finance team's scripts. To see whether each answer is valid Python, he has been saving it to a file and opening it in his IDE to look for red underlines.

Code-based grading automates this with Python's `ast` module. In a prompt evaluation, the code grader is code that checks an output's syntax, and its Python validator looks like this:

```python
import ast

def validate_python(text):
    try:
        ast.parse(text.strip())
        return 10
    except SyntaxError:
        return 0
```

`ast.parse()` builds an abstract syntax tree, a structured representation of the code, from the stripped text. A successful parse scores 10, and a `SyntaxError` scores 0. The function checks syntax validity. Whether the helper addresses the task accurately is left to a model grader, which covers task following.